**Q: I want thumbs-up reactions in my Zoom Video SDK web app, and I'd like to send them as structured data. Someone told me the command channel can carry a JSON string. True?**

That matches the example in the Video SDK for Web guide in the partner-built Zoom plugin for Claude. The command channel has its own feature client, which you get from the main client with `client.getCommandClient()`, and it sends data with `commandClient.send()`. The guide's sample payload is a reaction object passed through `JSON.stringify()`:

```javascript
// Command channel
const commandClient = client.getCommandClient();
await commandClient.send(JSON.stringify({ type: 'reaction', emoji: '👍' }));
```

The object has a `type` of `'reaction'` and an `emoji` field. It is the guide's example payload, and the call is awaited like other SDK operations.